`fill_fillable_fields.py` creates the filled-in PDF in the fillable-form workflow of the anthropics/skills pdf skill. It takes three arguments: the input PDF, the `field_values.json` file holding the value for each field, and the output PDF.

```
python scripts/fill_fillable_fields.py <input pdf> <field_values.json> <output pdf>
```

The script also verifies that the field IDs and values provided are valid. If it prints error messages, the skill tells Claude to correct the appropriate fields and try again.